Included plan credits pay for the Claude API, Claude Managed Agents, the Claude Agent SDK, and the Console playground, but some requests fall outside their coverage. If the only credits in an organization came from a Claude Max, Ultra, or Team plan, an uncovered request such as a Claude Code session has nothing to draw on. In that case Claude Code points the user to the Console billing address with this line:

```text
Credit balance too low · Add funds: https://platform.claude.com/spending/billing
```